A platform engineer keeps a nightly copy of details about his team's Claude coding work and compares the copies to spot edits. The comparison is slow, and he mostly wants to know which settings an edit involved.

The Compliance API activity feed reports this directly. The `ccr_session_updated` activity records that a Claude Code session's settings were updated, and `session_id` (like "cse_01HX...") identifies the session, meaning one coding interaction with Claude.

```
GET /v1/compliance/activities?activity_types[]=ccr_session_updated
```

The `updated_fields` array names the fields that were included in the update, for example "add_tags" and "remove_tags". Its entries are field names, so he can route or filter events by checking which strings appear. Those two names are examples rather than a full list. Because `updated_fields` is optional, his code should also handle an activity on which the array is absent.